An energy-analytics company moved its multiagent code reviewer from one laptop to several worker machines. Each worker now keeps its own record of finished work on disk, and the engineers need a shared record that remains after a process restarts.

Their reviewer derives from Claude Platform's orchestration mode example, where a Workflow tool runs subtasks as parallel subagents. In the Python version, each subagent run passes through a journaling helper:

```python
return journaled(prompt, lambda: run_subagent(model, prompt))
```

The journal behind it is a local JSON file, in keeping with a deliberately small example. A harness for real workloads typically swaps that file for durable journaling, meaning a store with two properties. It survives process restarts, and it stays safe when writers on different machines use it concurrently. The journaling pattern itself carries over unchanged; the company replaces the storage underneath it.